Devon, a game developer, began a Claude Code conversation with a vague question about slow loading, then worked out a plan in plan mode and accepted it. Looking through his saved conversations later, he finds that the label no longer resembles his opening question.

The change comes from accepting the plan. Claude Code gives an unnamed session a generated title, a short summary of the first prompt. Accepting a plan in plan mode replaces it with a generated title based on the plan, unless the user has already named the session. Had Devon set a name with `claude -n` or `/rename` first, accepting the plan would not have retitled it.

Both kinds of generated title work for resuming. Devon can pass either one to `claude --resume` or `/resume`, and Claude Code resolves it the same way as a name he set himself.